**Per-organization read and write limits**

The Plugins API's two main rate limits are 300 read requests per minute and 60 write requests per minute. Each applies to a Claude Enterprise organization as a whole: requests from all of the organization's API keys are added together. The counts stand apart from the organization's other Admin API limits, so plugin calls and other administrative calls are measured separately.